The `scribe` skill of the Zoom plugin for Claude covers five areas of Zoom AI Services Scribe: synchronous single-file transcription, asynchronous batch jobs, browser microphone pseudo-streaming through repeated short file uploads, webhook-driven batch status updates, and Build-platform JWT generation and credential handling. Among the trigger phrases listed in its frontmatter are these:

```yaml
triggers:
  - "zoom scribe"
  - "transcribe audio file"
  - "transcribe video file"
  - "batch transcription"
  - "fast mode transcription"
  - "build platform jwt"
```